**The purchase approval a librarian was afraid to click**

In a library acquisitions tool, one agent compiles book reviews while another places orders that need a librarian's sign-off. The review agent stops at the spending cap, yet the session keeps showing that it wants an answer about an order. The developer suspects a bug.

Claude Managed Agents is behaving as designed. If one thread is paused at the session's budget and another is waiting on a tool ask, meaning a tool call that needs the client's approval or result, the session-level `stop_reason` is `requires_action` rather than `budget_reached`. A paused thread therefore does not guarantee a `budget_reached` session.

The tool should respond as it normally would, with `user.tool_confirmation` for an approval or `user.custom_tool_result` for a custom tool's output. Settling the ask triggers no model request. Continuing the paused review work still takes a raised or removed budget.